Revenue looks steady at a small landscaping firm, yet its manager has noticed customers sounding less happy. He can't tell whether the two are related.

When the marketing-monday skill in Anthropic's Small Business plugin merges growth numbers, customer feedback and competitor moves, it has Claude look for places where they explain each other. It names four connections that usually matter. Sentiment sliding while revenue holds, which is his case, is the early warning that shows up in revenue two months out. A competitor's price move against a product whose margin is already thin is "a decision, not a note." A falling win rate with strong lead volume, plus review complaints about response time, is one story told twice. A quiet-customer list that grows alongside a new competitor location is churn with a named cause.